Readers of an interactive fiction game complain that a paragraph sometimes appears twice. It happens in turns that the game resumed and streamed, and the developer's first idea is to drop the repeated events entirely.

The game uses Resumable Messages, the Claude Platform beta enabled by the header `resumption-2026-10-08`, which carries on an unfinished turn from a resumption token. A stream can repeat output, and a delta, meaning one incremental piece of a content block, can be marked `replayed: true`.

The fix treats the screen and the stored block separately. For the display, the game skips a delta with `replayed: true` if the reader has already been shown that output. For the data, it still builds the block from every delta, replayed ones included. Dropping the events at the parser would break that second rule.